At a music-licensing search company, the developer who connected the team's cloud bucket to Claude never sees Anthropic's messages about it. The founder, who holds the `admin` role, gets them instead and assumes they're misdirected, since the company manages no encryption keys.

The emails went where they should. When a customer-owned storage bucket fails or recovers on the Claude API, Anthropic usually emails the organization members whose role lets them manage encryption keys, such as `admin`. The role decides the recipients, and no encryption key is needed to get the emails.

To reach the developer's own alerting, the company can register an endpoint for `external_storage.failed` and `external_storage.recovered` with organization webhooks (beta). An organization that has only customer-owned storage must first contact its Anthropic account team to request access.